**I'd like a managed-agent session to stay on the same VM from one turn to the next in the Vercel sandbox demo. How do I get that?**

Attach a Vercel KV store and make sure `KV_REST_API_URL` and `KV_REST_API_TOKEN` are set. With those in place, the webhook function in the Vercel self-hosted sandbox quickstart (anthropics/claude-quickstarts) records a `session_id → sandbox_id` mapping. On the next `run_started` event for that session, it reuses the sandbox if it is still running, and it calls `extendTimeout()` so that an active session keeps its VM across turns. The quickstart needs this external store because, by its account, Vercel Sandbox offers no tag or get-by-name API for finding a sandbox again.